On the Messages API web search tool, `max_uses` is the enforced limit: it caps the searches that a model such as `claude-opus-5-6` runs in a turn. This entry allows five at most:

```json
{
  "type": "web_search_20250305",
  "name": "web_search",
  "max_uses": 5
}
```

The system prompt has a different job. It steers the tendency, encouraging the model to search more readily or to prefer a direct answer. Claude Managed Agents do not offer `max_uses`.